# Shift Handoff: Approval Rollout, Two of Five Steps Finished

**System:** Claude Managed Agents (beta) on Amazon Bedrock. The `refunds` agent must now wait for a person before its toolset's calls run, which means the permission policy `{"type": "always_ask"}`. A coordinator, the agent that holds a list of other agents, lists `refunds`, `lookup` and `summarizer`.

**Done today**

1. I read `refunds` and updated it with `always_ask` on the toolset's `default_config.permission_policy` and on each `configs` entry that showed another policy. The update replaces `tools`, so I resent everything we keep.
2. I read the agent back. One entry still showed another policy, and a second full update fixed it.

**Left for you**

3. **Update the coordinator to name the new `refunds` version.** Its new sessions won't get the change before that. Send all three agents, because the update replaces the list. Copy the current `version` (C#, Go: `Version`) onto the `lookup` and `summarizer` entries. An entry sent without `version` moves to that agent's latest version, and we want both to stay where they are.
4. **Go through the code that starts sessions.** My update doesn't reach new sessions that name an older `refunds` version or that override the agent's tools. An override needs `always_ask` inside it, on the toolset and on each entry naming another policy.
5. **Archive and restart.** Existing sessions aren't touched by an agent update. Archive every existing session of `refunds` and every existing session of the coordinator, then start new ones.

Until step 5 is finished, don't report that approval is enforced for `refunds`.